**Troubleshooting: An Eval Shows a Result Nobody Expected**

*Symptom.* An eval comparing two prompts for a Claude API application reports a large, surprising gap between them, and the team wants to explain it or start optimizing around it.

*Likely cause.* A bug in the eval. The most surprising results usually turn out to be eval defects and not facts about the model. A faulty eval still yields authoritative-looking figures, which is why it cannot be trusted to rank models, prompts or configurations until it has been checked. About an hour of auditing routinely spares days of pursuing a phantom difference.

*First check.* Run a handful of cases through the whole pipeline, or find a recent results file. Discussions of eval quality are surprisingly often about code that is not working at the moment.

*Where to look.* Read the code, config and data directly. Do not audit from the README.

*Next check.* Write a short script that loads the entire case set and prints:

- the rate of exact duplicates and near-duplicates
- the balance of labels or categories
- length distributions for prompts and for expected answers
- schema validity and counts of missing fields
- any obviously malformed rows

This pass costs little, touches every case and works at any set size. It exposes truncated cases, repeated cases, skewed categories and broken rows. If it comes back clean, continue with a close read of sampled cases and with the harness and grader code before attributing the gap to the prompts.